An orchard-logistics developer wants Claude to draft picking rosters at dawn, let foremen ask follow-up questions from phones or laptops, and send traces of it all to the company's observability tool. The company uses Claude Enterprise with customer-managed encryption keys (CMEK), so its own key encrypts its Claude data.

The first two parts fit the unified Claude experience, which brings chat and Cowork together. Its chats on the web, in Claude Desktop, and in the mobile apps are encrypted with the company's key. So are its scheduled tasks: each task's name and instructions, and the content of its runs.

The traces are the gap. OpenTelemetry export from Cowork sessions in the cloud is off under CMEK. In the unified experience, that includes cloud runs of scheduled tasks and the part of a chat that runs in the cloud.